**Worked example: handing off a task in Claude Duet**

This example follows a hypothetical user, Priya, who has been given access to Claude Duet. Duet is Anthropic's app in which Claude acts as a proactive agent, released as a research preview on October 21, 2026. Each step rests on how Anthropic describes the app.

*First visit.* Priya opens Duet on claude.ai from her laptop. She already has memory, skills, and connected apps in her Claude account, and Duet carries all three over from that account.

*The handoff.* She gives Claude a task that involves one of her connected apps. In Duet, Claude does the tasks a user hands it and can take action in the apps the user has connected, so the request is within its role.

*Leaving the desk.* Priya shuts the laptop down before the work is finished. Claude keeps going after a user steps away. Duet has a virtual machine with a browser of its own, which is why neither her laptop nor her phone has to be on.

*Switching devices.* Later she picks up her phone. Besides claude.ai, Duet is offered as a standalone app on iOS and Android, so she can use it there too.

*Hearing from Claude.* The flow also runs the other way. Apart from the tasks Priya assigns, Claude brings her what needs her attention.